Moving Ruby code for Claude from one Amazon Bedrock endpoint to the other changes both the required gem and the client class. Code that uses the `InvokeModel` API on `bedrock-runtime` depends on `aws-sdk-bedrockruntime` and instantiates `Anthropic::BedrockClient`. Once the same application targets `bedrock-mantle`, its required gem is `aws-sdk-core`, and the class it takes from the Anthropic Ruby SDK is `Anthropic::BedrockMantleClient`.